A private university's library developer and a city transport department's developer are both building internal Claude tools, and both get stuck on company-style questions in the Enterprise Frontier Safeguards (EFS, in beta) application in Anthropic's Verification Portal.

The application treats such organizations differently. The private university adds an accreditation ID and can omit the registration number. The city department, as a public body, adds a government web page that names it and can omit the finance figure, majority owner and registration details. A public university sits between them: it adds both the accreditation ID and a government web page that names it, and can omit the finance figure, majority owner and registration number.

One exception applies. A separate legal entity, or a lab, enterprise or fund that a government owns or controls, still provides its registration details.